**Deciding whether the Buildkite plugin fits a task**

A developer who works with Buildkite through an AI coding agent can check two things against the Buildkite plugin's entry in the Claude plugin marketplace, found at claude.com/marketplace/plugins/buildkite.

**First, does the task fall within what the skills cover?** The plugin is a set of skills, and its listing names six subject areas for them: pipelines, migration, preflight, agent runtime, CLI (command-line interface), and API (application programming interface). Work on a pipeline matches the first of these, and a migration matches the second. A task involving the command line or the programming interface matches one of the last two. Preflight and agent runtime complete the set. A task outside all six is not among the areas that the listing claims.

**Second, is the coding agent one that the skills are meant for?** Claude Code and Cursor are both named explicitly. A developer using a different tool is not ruled out, because the listing also says the skills are for "other AI coding agents", although it does not name those agents individually.

Origin may also matter to the decision. The listing describes the plugin's contents as the official Buildkite skills, and it offers a link to the plugin's source code for anyone who wants to read it before installing.